**Are `/modernize-review-pane` and `/code-modernization:modernize-review` two names for the same command?**

They are separate commands in the Code Modernization plugin for Claude Code. The first belongs to the plugin's early-access live progress pane and opens the review deck, which pages through business-rule cards:

```
/modernize-review-pane [flagged|p0|all] [filter]
```

Its default selection is `flagged`: the P0 rules that have a defect, an SME note, or less than High confidence. The optional filter matches a rule's id, a domain, a title or a cited file. `/code-modernization:modernize-review` is the plugin's own command. It asks its questions in pop-ups and works without the pane, so it suits people who haven't turned the pane on.